**How to write a ticket classification prompt for Claude in Python**

This procedure builds the prompt that asks Claude to label a customer support ticket.

1. Define a function, `classify_support_request`, that receives the ticket text as `ticket_contents`. Build the prompt as an f-string and place the text between `<request>` tags.
2. Open with a clearly defined role: a classification system that carefully analyzes the ticket to work out the customer's core intent and needs.
3. Ask for two outputs in a fixed order. A one-sentence summary in `<summary>` tags comes first, and the label in `<intent>` tags follows.
4. Spell out the valid labels inside `<intents>` tags, and state that a request gets only one, the most applicable.
5. End with a reminder of the order and an instruction to return nothing but those two parts.

```python
def classify_support_request(ticket_contents):
    classification_prompt = f"""You will be acting as a customer support ticket classification system.

    <request>{ticket_contents}</request>

    Please carefully analyze the above request to determine the customer's core intent and needs.

    First, write a one-sentence summary of the request inside <summary> tags.
    Then, output the classification label inside an <intent> tag. The valid intents are:
    <intents>
    <intent>Support, Feedback, Complaint</intent>
    <intent>Order Tracking</intent>
    <intent>Refund/Exchange</intent>
    </intents>

    A request may have ONLY ONE applicable intent. Only include the most applicable one.

    Always include your summary before your intent. Return only the summary and the intent.
    """
```

This version is shortened, and the function does not call the API yet. If you would like a starting draft written for you, the Claude Cookbook has a metaprompt recipe, `misc/metaprompt.ipynb` in the `anthropics/claude-cookbooks` repository, which has Claude produce a first draft of the prompt.